Dana owns a two-chair hair salon and is comparing AI tools the way she compared her booking software: price, ease of use, and whether it works on her phone. She plans to paste in appointment records to spot slow weeks.

Her checklist is missing one item. Claude Academy's AI Fluency for Small Businesses course points out that AI introduces new privacy considerations, because some tools use your inputs to train future models. What Dana types or uploads may therefore be used for more than answering her question, depending on the tool.

The course teaches owners to evaluate AI tools based on their data handling policies. Before choosing, Dana reads each tool's policy to see how it handles what she submits, including whether inputs are used for training, and she weighs that next to price and convenience.